**Terse one:** Claude Compliance API, remote sessions, sort by last update. Which params are legal together?

**Answer:** On `GET /v1/compliance/apps/sessions/remote`, the sort and the lower bound come as a pair. `order_by=updated_at` needs `updated_at.gte` or `updated_at.gt`, and those filters need `order_by=updated_at`. The only other filter you can add is `organization_ids[]`, which rules out `project_ids[]` and `user_ids[]`.

```text
GET /v1/compliance/apps/sessions/remote?order_by=updated_at&updated_at.gt={timestamp}&organization_ids[]={org_id}
```

There is no upper bound: `updated_at.lt` and `updated_at.lte` are not available. On the first page, the lower bound has to fall within the last 30 days. A missing half of the pair, an extra filter, or a bound that is too old returns a 400 `invalid_request_error`.